The Messages API and Managed Agents both list classifier refusals as always on. A classifier refusal is a response, or in Managed Agents an agent turn, ended by a safety check on requests and responses. The feature covers select models, and its status is either available or beta depending on the API. On the Claude API, it's available in the Messages API and in beta in Managed Agents.